Fatima sits on a teaching committee that is skeptical of training produced by technology companies. Before she recommends anything about AI to lecturers, members want to know whether working educators helped write it and whose ideas it rests on.

For the Claude Academy course Teaching AI Fluency, she can give names. The course is the result of a long partnership between Anthropic and two professors: Rick Dakan of Ringling College of Art and Design and Joseph Feller of University College Cork. It is based on The AI Fluency Framework by Dakan and Feller. It also builds on their experiences in training fellow educators and in teaching that framework to their own students. Fatima can put both professors, their institutions, and the framework's authorship in her note to the committee.